**Dynamic context injection in Claude Code skills**

Dynamic context injection is a Claude Code feature for `SKILL.md` files. Claude Code runs the command on a line like the one below and replaces the line with the command's output before Claude sees the skill content.

```markdown
## Current changes

!`git diff HEAD`
```

In a `summarize-changes` skill, which summarizes uncommitted git changes and flags risks, this grounds the response in the actual working tree rather than in what Claude can guess from open files.